An agent team in Claude Code is a group of coordinated sessions managed by a lead, with the other sessions known as teammates. Orchestrating one involves three steps: setting up the lead and teammates, assigning tasks, and reviewing the work they produce. Agent teams are experimental and disabled by default.